**The basic XML tag pattern for interpolated data**

The standard XML tag pattern for a Claude prompt template surrounds a template variable with an opening tag and a closing tag whose name describes the content. The variable sits on its own line between them:

```
<sales_records>
{sales_records}
</sales_records>
```

Here `{sales_records}` is a placeholder that gets replaced with the actual records when the prompt is built, a step called interpolation. The tags stay in the final prompt and tell Claude where the sales records begin and end.